**I assumed there was an `is_archived` boolean on Bedrock session threads, but I can't find one. How do I know if a thread has been archived?**

The thread object has no such boolean; look at `archived_at`. On a session thread in the beta Managed Agents API on Amazon Bedrock, `archived_at` is a date-time string recording when the thread was archived, and it is null if the thread is not archived. Two other date-time fields sit beside it: `created_at` says when the thread was created, and `updated_at` says when it was last updated. Values look like `"2026-03-15T10:00:00Z"`. Of the three, only `archived_at` can be null.